**An inherited profile full of invalid values**

Marco took over a school district's Claude Desktop deployment and found several values reported as invalid. His predecessor's notes mention friendly reminders about outdated spellings, but those reminders no longer show.

The managed configuration contained spellings that Claude Desktop stopped accepting on October 7, 2026:

- header maps written as a string or list
- `inferenceGatewayAuthScheme: "auto"`
- `ask-session`
- the older `managedMcpServers` entry forms
- the `orgPluginSettings` record form

Claude Desktop v2.37337.1 (2026-10-13) removed the deprecation notices for these spellings and reported such a value like any other invalid value. On that release and later, nothing marks a value as merely outdated, so Marco searches the profile for each of the five forms himself. He rewrites the ones he finds, using the v1.40609.0 entry of the configuration changelog, which lists these spellings.